**Code review: a shell script that denies spend limit increase requests**

The script below calls the Deny Spend Limit Increase Request endpoint in the Claude API's beta organization API. Its author wants to deny a batch of pending requests for higher spending limits and then talk to each requester personally, with no automatic email.

```bash
for ID in "$@"; do
  curl https://api.anthropic.com/v1/organizations/spend_limit_increase_requests/$ID/deny \
      -H 'Content-Type: application/json' \
      -H 'anthropic-version: 2026-10-21' \
      -H "Authorization: Bearer $ANTHROPIC_API_KEY" \
      -d '{}'
done
```

**Request shape.** The URL, the JSON content type and the bearer token taken from `ANTHROPIC_API_KEY` are correct. The `anthropic-version` header is optional on this endpoint, and keeping it is fine.

**Notification.** The empty body does not match the goal. Without `suppress_notification`, Anthropic emails the requester on denial. That optional boolean is the endpoint's sole body parameter, so the fix is one line:

```bash
      -d '{"suppress_notification": true}'
```

**Reruns.** If the loop is interrupted, it can be restarted with the full list of IDs. The endpoint is idempotent on requests whose status is already `denied`, so the script needs no record of which IDs it finished.

**Approved requests.** Someone else may approve a request before the loop reaches it. Denying an `approved` request returns HTTP 400, and the script currently ignores the HTTP status. It should report those IDs, because they were not denied.

**Other failures.** The script should also print `error.details.error_code` from failed responses. This endpoint can return `sandbox_egress_restricted` there, with HTTP status 403, in addition to the general HTTP errors that any Claude API method can produce.